**Should I retry when Claude's response has a code execution call with no output, plus a call to my `lookup_order` tool? It looks like the sandbox run got dropped.**

Don't retry, because this is expected behavior on the Claude API. When Claude calls one of your client tools (tools that your application runs, like `lookup_order`) alongside the code execution tool, the API returns the code execution call without its result. Run your own tool and send back the `tool_result` blocks for the client tool calls. The code execution result then arrives in a later response. Treat the unmatched call as pending in your application, and look for its result after you have returned your client tool results.